If the Claude Code `db-reader` subagent attempts a Bash command containing a keyword such as DROP or UPDATE from its validation script's list, Claude Code stops the command from running. The check covers only the listed keywords, which is why the database account should be read-only. The subagent learns of the rejection through the text that its `PreToolUse` hook script sends to stderr: `Blocked: Write operations not allowed. Use SELECT queries only.`